When a legal entity contributes to Anthropic's k12-teacher-skills project, it is counted together with related entities as one Contributor. The group takes in any entity that controls it, any entity it controls, and any entity under common control with it. The party signing must be the copyright owner or a legal entity that the owner has authorized. These rules make up the definition of "You" in the project's Individual Contributor License Agreement, version 2.2.